Tools, prompts and resources from a Model Context Protocol (MCP) server each need a different shape before the Claude API can use them. A tool has to be a Claude API tool so the SDK's tool runner can execute it. A prompt's messages have to follow the Claude API message format. A resource can either sit in a message as a content block or be prepared as a file object to upload. Those four jobs, when you run the MCP client connection yourself, are what the Anthropic SDK's client-side MCP helpers perform.